A 400 error from a Claude Managed Agents memory store endpoint can be caused by sending two beta values together, the older `managed-agents-2026-04-01` and its replacement. This can happen when SDK code sets `betas` by hand and the newer value is added beside the older one. Remove the older value from those memory store calls and put `agent-memory-2026-07-22` in its place.